**My Claude agent has several tools, parallel calls and try/except handling. Surely that's too complex for an SDK helper, and I need to keep my own loop?**

The tool runner covers that case. It is the SDK abstraction that replaces the hand-written agentic loop, handling error wrapping, result formatting and conversation management internally. In the Python SDK it sits in the beta namespace. The `@beta_tool` decorator turns a plain function into a runnable tool and derives the input schema from its signature:

```python
import json

import anthropic
from anthropic import beta_tool

client = anthropic.Anthropic()


@beta_tool
def list_calendar_events(date: str) -> str:
    """List all calendar events on a given date.

    Args:
        date: Date in YYYY-MM-DD format.
    """
    return json.dumps({"events": []})


final_message = client.beta.messages.tool_runner(
    model="claude-opus-5-6",
    max_tokens=1024,
    tools=[list_calendar_events],
    messages=[{"role": "user", "content": "Am I free on March 30, 2026?"}],
).until_done()
```

Add your other decorated functions to `tools`, and `until_done()` gives you the final message once the loop completes.